A nurse has a free Saturday after a run of night shifts and wants to spend it walking somewhere green. She already talks to Claude about everyday plans and would rather look for a trail in the same place than open another app and start from scratch.

The AllTrails plugin fits this need. It is listed in the Claude marketplace under the tagline "Find your next hike," and its listing says it lets people find their next outdoor adventure with AllTrails directly in Claude. AllTrails is an outdoor exploration platform built around curated trails. To set it up, she opens the AllTrails page in the Claude marketplace, at claude.com/marketplace/plugins/alltrails, and selects "Add to Claude," a link that opens in a new tab.